**Configuration endpoints in the Zoom Phone API**

The Zoom Phone API groups its operations under tags, which are named categories of endpoints. The Phone inventory in the partner-built Zoom plugin for Claude (`skills/rest-api/references/phone.md` in anthropics/knowledge-work-plugins) mirrors the official Zoom API Hub OpenAPI document. Three of its tags are Settings, Setting Templates and Routing Rules.

The Settings tag separates phone account settings from account policies. Phone account settings live at `/phone/settings`, where GET (`phoneSetting`) reads them and PATCH (`updatePhoneSettings`) updates them. Account policies are addressed per policy type at `/phone/policies/{policyType}`, with GET (`GetAccountPolicyDetails`) and PATCH (`updateAccountPolicy`).

Four more GET operations in the same tag return porting and SIP data. Ported numbers are listed at `/phone/ported_numbers/orders` (`listPortedNumbers`), and their details are fetched at `/phone/ported_numbers/orders/{orderId}` (`getPortedNumbersDetails`). SIP groups are listed at `/phone/sip_groups` (`listSipGroups`), and BYOC SIP trunks at `/phone/sip_trunk/trunks` (`listBYOCSIPTrunk`).

Setting Templates is a smaller tag with four operations. On `/phone/setting_templates`, GET (`listSettingTemplates`) lists the templates and POST (`addSettingTemplate`) adds one. On `/phone/setting_templates/{templateId}`, GET (`getSettingTemplate`) returns a template's details and PATCH (`updateSettingTemplate`) updates it. The plugin's inventory lists no delete operation under this tag.

Routing Rules covers directory backup routing rules in five operations. Its layout resembles that of Setting Templates, with a delete added. GET (`listRoutingRule`) and POST (`addRoutingRule`) apply to `/phone/routing_rules`, while GET (`getRoutingRule`), PATCH (`updateRoutingRule`) and DELETE (`deleteRoutingRule`) apply to `/phone/routing_rules/{routingRuleId}`.